**Q: Claude Doc or Design pages: how does the `k12-lesson-differentiation` skill pick?**

The skill, in Anthropic's k12-teacher-skills repository, tells Claude to go by what a document needs, not what it is called. Each document in `differentiation.json`, the file that holds the lesson's content, becomes one or the other. A Claude Doc is the choice when exact format and style don't matter to the reader, as with a plan an adult reads. Design pages, which sit on one Design canvas, are the choice as soon as element placement, spacing, font size or blank space matter, or when the document must print exactly as laid out, such as a worksheet students write on. When Claude is uncertain, the instruction is to go with Design pages.